A targeted set, in the commerce-evals skill of the commerce-builder Claude Code plugin (anthropics/commerce-agents), is the group of eval cases that runs while one flow of a shopping or merchant agent is being changed. Only that flow's set runs on this occasion. What decides is the failure set, meaning the cases that failed, and it is read beside the failure set of the previous run, which serves as the baseline.